# Review comments on a team's PR Steward rollout plan

A team drafted internal notes for adopting PR Steward, the Claude Code agent that works on open GitHub pull requests as a GitHub App. Their sessions run in an Anthropic-hosted environment. A reviewer corrected three statements.

> Draft: "PR Steward never sees comments from people without write access."

This is too strong. Anthropic's service sends a session the comments and reviews written by the pull request's author, by people with write access to the repository, and by bots. That describes only what the service delivers. When the session reads the pull request directly, what anyone else wrote there is visible to it too. Please reword the note to say both things.

> Draft: "To change PR Steward's instructions, edit the instruction files on the pull request's branch."

PR Steward reads instruction files from the repository's default branch. The note should tell people to land the change on the default branch.

> Draft: "Once a reviewer leaves a review, PR Steward cannot dismiss it, because Anthropic's service blocks that."

Dismissing a review is not one of the requests that Anthropic's service refuses. It is left to GitHub's branch rules, and those rules control requests only on the branches that have them. To limit who can dismiss a review, configure it in GitHub. In a classic branch protection rule, one setting for this is **Restrict who can dismiss pull request reviews**. Please add a task to set such a rule on each branch where reviews need to stay in place.